# How to download the newest version of a plugin with the Python SDK

The Plugins API lets a Claude Enterprise organization fetch the files of any plugin version, which is an immutable snapshot of a plugin's files from one upload. The API is not offered to Claude Platform (Claude Console) organizations or to organizations with HIPAA readiness enabled. Both calls below need an Enterprise Admin API key with the `read:plugins` scope.

**Step 1: turn `latest` into a version ID.** `GET /v1/organizations/plugins/{plugin_id}/versions/{version}` returns a single version. It takes either a version ID or the literal `latest`, which means whichever version the plugin's `latest_version_id` points to when the request is made. This step is needed because the download endpoint, `.../versions/{version}/content`, accepts only a real ID. Reading `latest_version_id` or `served_version_id` from the plugin also gives you a usable ID.

**Step 2: stream the archive to disk.** Call `download` through `with_streaming_response`, passing the version ID positionally and `plugin_id` as a keyword, then write the body with `stream_to_file`.

**Step 3: open the file.** A download that was cut short can still report status `200`, and the response does not give the archive's size, so opening the archive is the check to run.

```python
import zipfile

import anthropic

client = anthropic.Anthropic()
plugin_id = "plugin_01Hq3vX8kZcN2mB7pR4tY9wL"

version = client.organization.plugins.versions.retrieve(
    "latest",
    plugin_id=plugin_id,
)
version_id = version.id
path = f"{plugin_id}_{version_id}.zip"

with client.organization.plugins.versions.with_streaming_response.download(
    version_id,
    plugin_id=plugin_id,
) as response:
    response.stream_to_file(path)

with zipfile.ZipFile(path) as archive:
    print(archive.namelist())
```

The last block uses Python's standard `zipfile` module, which raises an error when the file cannot be read as a ZIP archive. The newest version is not always the one members receive; to review that one, use the plugin's `served_version_id` as `version_id`.